The `/teleport` hint arrived in Claude Code 2.1.223 and appears in cloud sessions. It tells the user how to carry on with a cloud session locally, by showing the command to run. That command passes the session's id to the `--teleport` flag of `claude`:

```
claude --teleport <session id>
```